How do you loop over the items of a stream after asking the Anthropic C# SDK for the raw HTTP response? A streaming Claude API call made with the `WithRawResponse` prefix can be deserialized to an `IAsyncEnumerable`, the .NET interface consumed by `await foreach`. Non-streaming raw responses use `Deserialize()`, while the method that does this job for a stream is `Enumerate()`.

```csharp
using System;
using Anthropic;
using Anthropic.Models.Messages;

AnthropicClient client = new();

MessageCreateParams request = new()
{
    MaxTokens = 1024,
    Messages = [new UserMessageParam { Content = "Tell a short story" }],
    Model = Model.ClaudeOpus5_6,
};

var raw = await client.WithRawResponse.Messages.CreateStreaming(request);
Console.WriteLine(raw.StatusCode);

await foreach (var item in raw.Enumerate())
{
    Console.WriteLine(item);
}
```